**While finance decides whether to raise the cap, can I send follow-up instructions to a Claude Managed Agents session that's paused on budget, so they're waiting when it resumes?**

No. Once the session's most recent `session.status_idle` event shows `stop_reason` as `budget_reached`, any further `user.message` event comes back with a 400. A message can't wake the session. The only things that resume it are changing its budget or removing the budget.

Hold the instructions in your own application until the budget decision is made. To know when you're in this state, treat the `session.status_idled` webhook as a prompt to list the session's events and check `stop_reason` there, because the webhook payload doesn't include the reason and neither does the session object.